**Following one session through self-hosted Claude Managed Agents**

A script asks an agent to run a project's tests. The deployment is self-hosted Claude Managed Agents, so the server and sandboxes are on the team's infrastructure, and the inference provider is the default, the Claude API. Three credentials authenticate the traffic, one for each connection.

**Script to server.** The script uses the SDK to start a session. Its requests are authenticated by the server API key. The `ant` CLI and the admin CLI, `cma-server-admin`, hold that key too.

**Server to inference provider.** The server runs the agent loop and calls the provider whenever the agent needs the model. The inference credential authenticates the call. The server sends the conversation so far, and because the destination is the Claude API, the call also includes the IDs of the session, its agent, and its environment.

**Worker to server.** Suppose the agent calls its shell tool to run the test command. The server never runs shell or file tools itself. A worker, either an `ant beta:worker` command or an SDK worker, polls the server, takes the work, and runs the command in a sandbox. The worker holds an environment key, whose reach is one environment's work queue plus the sessions in that environment.

**Server to inference provider again.** The next model call once more carries the conversation so far. It now includes the tool input (the test command) and the tool result (the test output), so both leave the team's network for the inference provider.